# Reserved marketplace names in Claude Code

Claude Code installs plugins from catalogs called marketplaces, and each marketplace is registered under a name. Some names, such as `claude-community`, are reserved for official Anthropic marketplaces. Only repositories under `github.com/anthropics/` may use them.

The rule is enforced at several points. The first is registration. When the source isn't an `anthropics` GitHub repository, `claude plugin marketplace add` rejects the reserved name and prints `Failed to add marketplace:` with a sentence explaining the reservation. If the source is neither GitHub nor Git, a local directory for example, the sentence closes with `can only be used with GitHub sources from the 'anthropics' organization`.

The second point is every later load or refresh. A marketplace that is already registered under a reserved name from an unofficial source stops loading, and so do the plugins installed from it. Running `claude plugin marketplace update <name>` in the shell then prints `Marketplace "<name>" is registered from an untrusted source`. Versions before v2.1.205 tested the name only at the time of adding, so an entry registered before its name became reserved continued to load.

A name can also be refused when it is another spelling of a reserved name. In that case the report is `Marketplace "<name>" is added but ignored`, followed by `(see the debug log)` where a reason would normally stand, and the debug log identifies the entry. The remedy is to remove the marketplace, with the command shown after `Remove it:` if the line includes one. Adding it back under the same name is refused again.